**Design note: the colored git status line for Claude Code, in Bash**

The goal is a single row in Claude Code's status line, the script-generated bar at the bottom of the interface, that shows the model, folder, branch and pending changes.

```bash
#!/bin/bash
input=$(cat)
MODEL=$(echo "$input" | jq -r '.model.display_name')
DIR=$(echo "$input" | jq -r '.workspace.current_dir')
GREEN='\033[32m'
YELLOW='\033[33m'
RESET='\033[0m'

if git rev-parse --git-dir > /dev/null 2>&1; then
    BRANCH=$(git branch --show-current 2>/dev/null)
    STAGED=$(git diff --cached --numstat 2>/dev/null | wc -l | tr -d ' ')
    MODIFIED=$(git diff --numstat 2>/dev/null | wc -l | tr -d ' ')
    GIT_STATUS=""
    [ "$STAGED" -gt 0 ] && GIT_STATUS="${GREEN}+${STAGED}${RESET}"
    [ "$MODIFIED" -gt 0 ] && GIT_STATUS="${GIT_STATUS}${YELLOW}~${MODIFIED}${RESET}"
    echo -e "[$MODEL] 📁 ${DIR##*/} | 🌿 $BRANCH $GIT_STATUS"
else
    echo "[$MODEL] 📁 ${DIR##*/}"
fi
```

**Two data sources.** Model and directory come from the JSON that Claude Code writes to stdin, captured with `cat` and parsed with `jq`. Everything about the repository comes from git commands.

**Repository test first.** `git rev-parse --git-dir` decides which branch of the script runs. Outside a repository the output is only the model name and directory.

**Counting by lines.** The line count of `git diff --cached --numstat` is the number of staged files, and that of `git diff --numstat` is the number of modified files. A zero count displays nothing.

**Color as a label.** Staged files appear as a green `+N` and modified files as a yellow `~N`. The ANSI codes are `\033[32m` for green, `\033[33m` for yellow and `\033[0m` for a reset to default, and `echo -e` prints them.

**Short folder name.** `${DIR##*/}` keeps the last segment of `workspace.current_dir`.